**Q: I'm poking around the triage references folder in the On-Call Kit repo and trying to picture how these files change over time. Are the examples all supposed to be at the same stage of maturity?**

They are deliberately at different stages. In Anthropic's On-Call Kit (`anthropics/oncall-kit`), the reference files in `skills/triage/references` are example playbooks for triaging incidents, and together they show what the kit calls a growth gradient. `test-failures.md` and its siblings are the medium shape, which is how a reference looks a few weeks in. `deploy-rollout.md` shows what a quarter of accreted incidents looks like. To see both stages, read `test-failures.md` first and then compare it with `deploy-rollout.md`. The content of `test-failures.md` is labeled fictional and is meant to be replaced.